You don't have to write the tool execution loop by hand when using tools with Claude in Ruby. Define a tool as an `Anthropic::BaseTool` subclass (called `Calculator` in this example), pass an instance of it in `tools`, and read the output through `each_message`. The Anthropic Ruby SDK helper that runs the loop is `tool_runner`, called on `beta.messages`.

```ruby
anthropic = Anthropic::Client.new
anthropic.beta.messages.tool_runner(
  model: Anthropic::Model::CLAUDE_OPUS_5_6,
  max_tokens: 1024,
  messages: [{role: "user", content: "What's 15 * 7?"}],
  tools: [Calculator.new]
).each_message do |message|
  puts message.content
end
```